**Are Claude Code artifacts always a frozen snapshot?**

*My understanding is that a published artifact only shows whatever data Claude had when it built the page. So a status board would go stale, right?*

That describes versions before Claude Code v2.1.209, where Claude publishes the page with the data the session gathered while building it. From v2.1.209 on, an artifact (the web page Claude Code publishes to claude.ai) can call MCP connectors, the tools connected to a claude.ai account, each time someone views it. Viewers then get current data instead of what the original session collected.

Connector calls from artifacts work on Pro, Max, Ultra, Team, and Enterprise plans. By default, each call goes through the account of the person viewing the page.